**Troubleshooting: `high` effort used fewer thinking tokens than `medium`**

*Symptom.* You sent the same prompt to the Claude Messages API at several effort levels, and a higher level reported less thinking than a lower one. Effort controls how many tokens Claude spends on a response, and the levels ascend as `low`, `medium`, `high`, `xhigh`, `max`, so the result looks backward.

*Likely cause.* Token use at one level varies from run to run. Anthropic saw this in a three-run comparison on Claude Opus 5.5: thinking ranged over 19–116 tokens at `high` and 77–97 at `medium`, which means one `high` run thought less than every `medium` run. The remaining levels in that comparison recorded 14–16 thinking tokens at `low`, 234–275 at `xhigh` and 2,958–6,427 at `max`.

*Check the fields you are reading.* With the Python SDK, given a `response` returned by `client.messages.create`, the two counts come from different places:

```python
details = response.usage.output_tokens_details
thinking = details.thinking_tokens if details else 0
output = response.usage.output_tokens
```

The conditional falls back to 0 when `output_tokens_details` is missing.

*Check what you are comparing.* Reply length may tell you little about the level. In the Claude Opus 5.5 runs, the prompt asked for under 200 words, and the visible answer came to about 400–480 tokens whatever the level. Thinking tokens accounted for the differences.

*Fix.* Stop judging from single calls. Gather many prompts, run each of them at every level your model supports, and compare the averages per level.